A team running a recipe chatbot figures that questions like "can I swap butter for oil?" need no deliberation, so they try to switch Claude's reasoning off. On `claude-opus-5-6` the request returns a 400, and lowering the effort setting changes nothing. Claude Opus 5.6, Claude Sonnet 5.6 and Claude Opus 5.5 always think. In the Messages API, `"thinking": {"type": "disabled"}` yields a 400 on these three models at every effort level, and a thinking budget yields a 400 too. Two request forms are valid and equivalent: leave `thinking` out, or send `{"type": "adaptive"}`. The team drops the field and, to change how deeply the model thinks, uses `output_config.effort`.

```json
{
  "model": "claude-opus-5-6",
  "max_tokens": 16000,
  "messages": [{"role": "user", "content": "Can I swap butter for oil?"}]
}
```